After each removal of one of Claude's network rules, a coworking-space operator's admin page has to drop the matching row from its table. The developer's first draft looks for hosts and an `id` field in the reply and finds neither.

Deleting a domain entry (an allow or block rule in a Claude Tag Bundle) through the Claude Tag API returns a short confirmation in place of the full entry:

```json
{
  "type": "bundle_domain_deleted",
  "bundle_domain_id": "apr_01Tk7mWb4XcQ9dF2yLs8Vn3e"
}
```

There are two fields. `type` is `bundle_domain_deleted`, and `bundle_domain_id` holds the `apr_` ID of the entry that was removed. If the Python result of the delete call is stored as `deleted`, the ID is `deleted.bundle_domain_id`, and the page can use it to find the row. The Claude Tag API is in beta and serves Claude Enterprise organizations only.